Two things must happen before reasoning from turn one can inform turn five of a Claude API conversation. First, your code includes the earlier thinking blocks (the parts of a response that carry Claude's reasoning) in the later request, since Claude builds on that reasoning only when it comes back. Second, the platform works out which of those blocks the model may use. On models such as Claude Fable 5.2 and Claude Haiku 5.5, that second step is called preserved thinking.